Claude API fast mode comes with conditions that are specific to it: a list of supported models, platform availability, access, pricing and rate limits. Whether a beta header is required depends on the model. Fast mode can't be combined with certain things, and it interacts with prompt caching. There is also a documented fallback pattern. The page `https://platform.claude.com/docs/en/build-with-claude/fast-mode.md` covers all of these, plus which tokens the pricing applies to.